**Turns of reasoning lost, defined**

"Turns of reasoning lost" is the yardstick that sets the order of repairs when a Claude API integration breaks preserved thinking, the check on models such as Claude Mythos 5.2 that ties each `thinking` block to the history before it. One edit invalidates every thinking block that follows, so the position of the break matters: an early one costs more blocks than a late one. By this yardstick, a cause that hits all conversations at turn 2 outranks a cause that hits one conversation in ten at turn 30.